**A host running our Claude Enterprise MCP tunnel may have been accessed, and both our setup token and connect token could be exposed. I assume I just run the leaked-token steps once per token?**

No. The leaked-token procedure for MCP tunnels covers one kind of exposed token: either a setup token or a connect token. Its last step, deploying new connect tokens, applies only when a connect token leaked.

Your situation is wider than that. Check the conditions for responding to a compromise when both kinds of token could be exposed, or when anything else could be, such as stored keys, a host, or an Owner's account. You have two of those. One check comes earlier: a tunnel whose page shows a **Beta** badge or **Beta token**, or lacks **Connect tokens**, starts with the research preview tunnel response.